The `slack` field of a Claude Tag API channel object holds Slack's own `workspace_id` and `channel_id`, and those values are what an integration should key its records by. The API, in beta for Claude Enterprise organizations, also assigns its own `slch_` channel IDs and `slws_` workspace IDs, but these can change, after which the old value returns `404`. With Slack's IDs saved, you can look the channel up again by calling List Slack Channels with `slack_workspace_id` and `slack_channel_id`.